**$4.00 in, $20.00 out: which Claude model is that?**

A rate of $4.00 per million input tokens and $20.00 per million output tokens belongs to the model recommended for most tasks on the Claude API. At those prices, an output token costs five times as much as an input token. Unless a workload is high-volume production traffic or a simple, speed-critical job, this is the one to reach for: Opus, with the ID `claude-opus-5-6`.